**The build plan template in Anthropic's long-horizon coding agent demo**

The GitHub repository anthropics/riv2025-long-horizon-coding-agent-demo holds an autonomous agent system that builds full-stack applications from GitHub issues. It was made for the AWS re:Invent 2025 demo and is now archived, with no further maintenance. One of its files, `prompts/BUILD_PLAN_TEMPLATE.md`, is what Claude reads when it helps a user write the `BUILD_PLAN.md` for a new project. Each part of the template carries comments on what to fill in, along with notes on CI/CD compatibility, meaning how a choice fits the repository's build and deployment pipeline.

The template is written in XML style under a root element named `<project_specification>`. Its elements include the following, in this order:

```
project_name
overview
technology_stack        (frontend_application, data_layer, build_output)
infrastructure          (cdk_stack, cdk_testing, database_design)
api_contract
core_data_entities
pages_and_interfaces
core_functionality
aesthetic_guidelines
final_integration_test
```

After the name comes `overview`, which should run to 3-5 paragraphs. Those paragraphs explain what the application does and whom it serves, describe the key user workflows and the value proposition, state the high-level architecture choice (monorepo or separate repos, monolith or microservices), and say how the frontend and backend communicate, for example through a REST API via an environment variable or through GraphQL.

An architecture note inside `overview` gives the layout to use. Projects are to be structured as a monorepo, a single repository holding every layer, with four directories. `shared/` contains shared types and schemas and is the source of truth for the API contract. `frontend/` holds the client application, `backend/` holds the server-side handlers, and `infrastructure/` holds infrastructure-as-code (IaC) definitions such as CDK or Terraform.